Two administrators at a logistics firm deployed the same startup line to different machines. On Tomás's machines, sessions quit immediately. On Aiko's older machines, sessions ran without complaint, but the instructions Anthropic sends for each session had vanished.

Both operate runners in a Claude Code self-hosted environment (public beta on Team and Enterprise plans), and their wrapper script ends with:

```bash
exec "$CLAUDE_RUNNER_CLAUDE_BIN" "$@" --append-system-prompt "$(cat /opt/team-instructions.md)"
```

The result depends on the Claude Code version. On v2.1.281 or v2.1.282, the command exits with `Cannot use both --append-system-prompt and --append-system-prompt-file`. On earlier versions, the added text replaces the control plane's prompt with no error, which is what Aiko hit. From v2.1.283, Claude Code uses both, the control plane's prompt first. Tomás and Aiko should each update to v2.1.283 or later first, or move their own text to the runner image's `CLAUDE.md`.